**Comparison: CodeRabbit's planning system and Claude Code**

CodeRabbit, an AI code review platform, built a planning system on Claude that works alongside Claude Code. David Loker, CodeRabbit's VP of AI, said in Anthropic's May 27, 2026 article that the system "is not meant to replace Claude Code's Plan Mode." He described it as a higher-level orchestration that runs earlier and points Claude Code in a narrow, correct direction, with everything that needs to be explicit made explicit and every assumption known.

| | CodeRabbit's planning system | Claude Code |
|---|---|---|
| Order | Runs first, before code generation | Runs after the plan exists |
| Work | Coordinates multiple Claude models to analyze requirements and surface assumptions | Picks up the plan |
| Output | A collaborative product requirements document (PRD) | A fine-grained implementation plan |

The PRD is the structured execution plan: it defines what should be built and the constraints it must meet. It is created with full context, validated by stakeholders across the team, and reviewed before implementation begins. Because it records what was decided and why, teams can use it to avoid rework, to verify later that the output matched the original intent, and to onboard new engineers.

Anthropic's article observed that in an AI-native coding workflow, many decisions that once came up during code review are now made earlier, in the planning layer. Loker called CodeRabbit's system a team-wide planning system in which "the plan itself becomes a quality gate." In his account, a really good plan upfront has a very pronounced downstream effect and leads to much better code.